**Q: The other side is producing someone to testify for the company rather than just for themselves. Does the claude-for-legal deposition skill treat that differently?**

It does. The deposition-prep skill in Anthropic's claude-for-legal litigation-legal plugin lists a corporate representative, deposed under 30(b)(6) or a state equivalent, as its own witness posture. It notes distinct rules on three points: topic designation, binding the entity, and the distinction between the witness's personal knowledge and corporate knowledge.

Claude is instructed to research the applicable deposition rule for the forum and the 30(b)(6) or state-equivalent procedure. It is also to confirm three things: which topics were designated, who was produced as the representative, and the scope of the binding testimony.